# Worked example: fact-checking an investor update with a dynamic workflow

A Claude Cookbook notebook published on July 22, 2026 fact-checks a draft investor update for a fictional cycling-gear store, OrbitCart. It uses the Python Claude Agent SDK, the model `claude-sonnet-5-5` and a Claude Code dynamic workflow, which is a JavaScript script that Claude writes to orchestrate subagents.

**The task.** The draft makes 10 factual claims. A directory of documents holds the ground truth: a monthly sales CSV, customer survey results, an uptime report and press mentions.

**Why a workflow fits.** The job has many pieces, calls for real judgment and needs a verification step. Document audits, content migrations, research synthesis and triage queues share that shape.

**How the work is organized.** The notebook checks the report with parallel verifier and skeptic subagents. A workflow script can spawn its subagents in parallel or in stages, and it keeps their results in variables. Filtering, loops and verification passes are plain code that operates on those variables.

**Optional model routing.** By default, all agents run on the session's model, here `claude-sonnet-5-5`. A user who wants a split says so in the prompt, for example: "Use a cheaper model to extract the claims and the strongest model for the hard judgment calls." The script can then route each stage accordingly.

**What it costs.** An end-to-end run of the notebook comes to roughly $2 to $4 in API usage, and more when a failed stage makes the run retry.